**Q: More tools make a better agent, right? I was going to enable `web_search` and `web_fetch` on every Claude Managed Agents agent our Java team ships, just in case.**

"Just in case" is not a reason to enable them. These two web tools in the agent toolset should have `enabled` set to true only when the job, as it is described, needs the web. Look at the actual task description. An agent asked to research a topic online needs web access, so switch the tools on for it. An agent asked to review a code module has no such need, so leave them off. The same applies to general-purpose or open-ended agents: the possibility that some future request might involve the web does not count, and both tools stay off.